The stakeholder-update skill in Anthropic's Product Management plugin offers four tips for engineering updates. It says to link to specific tickets, PRs and documents, since engineers want to click through for details. When priorities change, the update should explain why, because engineers are more bought in when they understand the reason. It should be explicit about what is blocking them and what is being done to unblock it. Information that does not affect their work should be left out.